At a small agency, Hannah ships a TypeScript agent on the Claude Agent SDK that includes a deployment skill. She doesn't want junior staff to trigger it by typing the command directly, and she'd like extra notes attached whenever someone types one of the other skills.

She needs the `UserPromptExpansion` hook, a callback that fires when a user-typed command, or an MCP prompt, expands into a prompt before it reaches Claude. At that point the hook can block a command from direct invocation, or add context when a skill is typed. She registers it under the `UserPromptExpansion` key in the `hooks` object of her `options`.

Two limits apply. The hook doesn't fire when Claude invokes a skill itself, so it won't catch Claude choosing the deployment skill on its own. It is also TypeScript-only and can't be used from the Python SDK.